**Tool calls would run on hardware we control if we moved to self-hosted workers. Does that move change the HIPAA status of a Claude Managed Agents deployment?**

It doesn't. Claude Managed Agents is not eligible for HIPAA, and the ineligibility applies to all of its sub-features, which includes the beta self-hosted workers. How you deploy them has no bearing on this. An always-on worker that polls the queue, a webhook-triggered handler, and a fresh sandbox for each session are all still part of Managed Agents.

Don't carry over the exception for zero data retention (ZDR). Self-hosted Managed Agents under Legacy ZDR is exempt from the ZDR ineligibility only, and HIPAA has no matching carve-out. The affected endpoints are `/v1/agents`, `/v1/sessions` and `/v1/environments`.